Listing the sources to pull from is one reason the Claude Cowork week-ahead prompt works. The prompt spells out "last time we met, related Slack threads, attached docs, open items I owe", and that list tells Claude exactly which sources to chase for each meeting on the calendar. The resulting brief is grounded in that material rather than generic.